The MindMeister MCP server lets an AI assistant, after authorization, get mind maps out of a MindMeister workspace in two ways. It can share a map through a view-only link, or it can export the map to a file. The export formats named in MindMeister's Claude marketplace listing are four: PDF, PNG, DOCX and TXT.